Image, video, audio and 3D models gathered in a single workspace are among the features advertised for an AI video agent on the Claude Marketplace. The word "cutting-edge" is the listing's own description of those models. The workspace in question belongs to OpenArt, a platform for advertising and marketing teams, film and TV studios, and social media creators.